**No PowerShell here. Other ways to find a sensitivity label's GUID for Claude for Office?**

There are two. Open the label for editing in the Purview compliance portal, and its GUID is visible in the URL. Alternatively, use Microsoft Graph Explorer and send this request:

```
GET /security/informationProtection/sensitivityLabels
```

Either route gives you the GUIDs of your Microsoft Purview sensitivity labels. Those are the values that the Claude for Office add-in's `access_policies` allow/deny statements match with the `mip_label_guid` identifier type. The access-policies command in Anthropic's claude-for-msft-365-install plugin offers these as the fallback for admins who can't run the Purview compliance PowerShell module.